**Q: Our bootstrap server was down this morning, yet Claude Desktop still showed our organization's display name. I thought it saved nothing between launches?**

It saves a little. A bootstrap server is the HTTPS endpoint your organization hosts to return each user's Claude Desktop configuration as JSON. The app holds the full response in memory and doesn't save it for the next launch, but each device keeps a small record from the last response it applied. The settings in that record, such as `deploymentDisplayName`, apply at the next launch until the app applies a new response.

Signing out of Claude Desktop deletes the record. To be sure that one of these settings applies before the app gets a response, set it in the device's own configuration too.